A farm equipment dealer network is choosing where to host its parts-and-repair assistant. The shortlist covers AWS, Google Cloud and Microsoft. Thabo, the lead developer, depends on resending declined questions to a second Claude model and wonders whether that narrows the choice.

It doesn't rule out any of the three. Retrying a refused request on another model means detecting `stop_reason: "refusal"` in the app's code, sending the request to a second model and keeping the conversation there. It is stable on seven platforms:

- Amazon Bedrock
- Amazon Bedrock (bedrock-runtime)
- Claude Platform on AWS
- Claude Models on Google Cloud (Anthropic managed)
- Claude Models on Google Cloud (Google managed)
- Microsoft Foundry
- Claude API

Thabo still handles the case where every model declines, since the last refusal stands and the assistant shows its own message.